A logistics company is moving its shipment-tracking assistant from the Claude Messages API to Managed Agents. The developer's old code attached a `tools` list to each request and scanned replies for `tool_use` blocks, and she needs to know what replaces that for the in-house tracking function.

Managed Agents handles custom tools through the agent and through events. The tool is declared on the agent itself, with its `type` set to `"custom"`. When Claude calls it, the application receives an `agent.custom_tool_use` event. For a call that is allowed, the application answers by sending a `user.custom_tool_result` event carrying the result.

The two products line up piece by piece. The declaration on the agent takes the place of the request's `tools`, `agent.custom_tool_use` corresponds to the `tool_use` block, and `user.custom_tool_result` corresponds to the `tool_result` block. Custom tools are available there with all models.